A failing test run should not crash an agent loop, and in Anthropic's Python orchestration mode example for the Claude API (`claude-opus-5-6`) it comes back as a result. The bash handler first writes `[bash] <command>` to stderr, then runs the command. A nonzero exit puts "(exit code N)" ahead of the output. Passing the 60-second `BASH_TIMEOUT_SECONDS` limit yields "command timed out after 60s". A missing, empty or non-string `command` yields "bash error: no command was provided." All three set the returned `is_error` flag to True, as in the timeout branch:

```python
except subprocess.TimeoutExpired:
    return f"command timed out after {BASH_TIMEOUT_SECONDS}s", True
```